**Deletion protection is off on my Claude Tag channel, so the removal should go straight through, right?**

Only if the API accepts it too. The Claude Tag API (beta, Claude Enterprise organizations only) refuses to remove a channel where Claude is on, and the error code is `slack_channel_enabled`. Apply `enabled = false` in the channel resource's `settings` first, then remove the channel. Keep your other settings declared during that apply, since Terraform clears `instructions`, `model`, `environment_id` and `guest_policy` when they're omitted.

One case reverses this advice. Under a restricted compliance configuration, such as zero data retention, the API removes the channel even while Claude is on and refuses setting changes, so don't touch `enabled` first.